# Self-check quiz: hillclimb state schema v2

These true-or-false items cover hillclimb eval reporting, in which an adapter turns a run directory into `state.json` and a renderer turns that file into `report.html`.

**1. Rows in `results.jsonl` must name their case identifier `prompt_id`.**
False. The built-in `adapter.load()` accepts `prompt_id`, `id` or `case_id`.

**2. A `_state.json` without `metrics` is still usable.**
True. The built-in adapter infers the metrics from the union of the `grade` keys. The v2 schema defines the adapter's output; it is not a list of input requirements.

**3. `headlineMetric` is a correct spelling for a field in `state.json`.**
False. The file is JSON with `snake_case` names, so the field is `headline_metric`, found inside `summary`.

**4. A custom adapter identifies the format with `schema: "hillclimb/v2"` and can rely on array order.**
True on both counts. That top-level value names the schema, and arrays preserve their order.

**5. `summary.val` is the headline score.**
False. `test`, `val` and `train` are all optional `SplitScore` values, and `test` is the headline, displayed with confidence interval bars.

**6. `summary.headline_metric` holds a number.**
False. It holds a metric id, naming the metric behind the three split scores, and it serves as the title of the score-by-split chart.

**7. A CI job can parse adapter `warnings` out of `state.json`.**
False. `load()` returns `warnings` (strings), `errors` (strings) and `trace_stats` (objects) in memory, and `build-report.mjs` prints them to stderr under `--check` only. It strips all three before writing `state.json` or `report.html`, because they may include absolute paths and filesystem error text.